**Where the MCP Gateway container finds its config and tunnel data**

On a Docker Compose host running MCP Tunnels, currently in private beta, the gateway that routes Claude's requests to private MCP servers sees two host paths and can write to neither. The file `./config/mcp-gateway.yaml` appears inside the container as `/etc/mcp-gateway/config.yaml`, and the folder `./tunnel-data` appears as `/data`; each mount ends in `:ro`. The container is built from the image `us-docker.pkg.dev/anthropic-public-registry/images/mcp-gateway`, and the reference `docker-compose.yaml` declares it as the `mcp-gateway` service.